**Joint budget for cases and repetitions in a Claude eval**

The cases-and-reps budget is an up-front decision about how many inputs an eval has and how many times each one runs. It belongs before hill-climbing (iteratively improving a Claude app against the eval) begins. To set it, put the eval's noise floor, about `1/sqrt(n·reps)` for a pass-rate with `n` cases and `reps` repetitions, next to the improvement the app's owner would act on, and choose both quantities together. Without this step, several paid rounds may pass before anyone notices that the eval could not have seen the win.